The founder of a small podcast-transcript summarizer plans her work a few months out and worries that the Claude model she depends on could vanish overnight. She wants to know how much warning to expect and where it shows up.

For publicly released Claude models, Anthropic gives at least 60 days' notice before retirement, the point at which a model becomes unavailable and requests to it fail. The notice arrives in two ways. Anthropic announces the retirement on its model deprecations page, and it emails customers who have active deployments of that model on the Claude API.

Since her summarizer calls a publicly released model on the Claude API, she can treat 60 days as the minimum window for testing and switching to a replacement. Checking the deprecations page regularly, as Anthropic advises, gives her a second way to see the announcement.